**If the helper library in the docx skill doesn't have a method for some tricky edit, I can still get at the underlying document tree, right?**

Yes. The Document library, the Python library for OOXML manipulation that the docx skill uses on existing Word files, offers two levels of access. High-level methods cover common operations, and direct DOM access covers complex scenarios. In scripts for redlining (review with tracked changes), the skill has Claude follow a set order: find the nodes with `get_node`, implement the changes, then call `doc.save()`. The patterns for these scripts are in the "Document Library" section of `ooxml.md`, the skill's reference file. The docx skill appears as an example in Anthropic's November 2025 article "How to create Skills: Key steps, limitations, and examples".